**Checking what a Claude Code background session has output**

To see the recent output of a session that Claude Code is running in the background, a user needs either the session's ID or, starting with Claude Code v2.1.290, a portion of its name. That identifier goes after `claude logs`, which writes the output to the terminal. For a background session whose ID is `7c5dcf5d`, the call looks like this:

```
claude logs 7c5dcf5d
```